**Starting a Claude Code session**

Before you can switch models with the `/model` command in Claude Code, a session has to be open, and there are two ways to begin one. In the Claude Desktop app, open the tab labeled "Code". At a command line, run `claude` in your terminal. Either route gives you a Claude Code session.